**Approve Connector Request (beta Claude API)**

Approve Connector Request acts on an organization's Connector Request for one directory connector, identified in the path:

```
POST /v1/organizations/connector_requests/{directory_connector_id}/approve
```

A call to this beta Claude API endpoint has two effects. It enables the directory connector for the organization, and it approves every member who is waiting on that connector. The path names the connector and not an individual member.